Keeping a way back in is Anthropic's recommendation for any Claude Platform or Claude Enterprise organization that uses the IP allowlist (beta). It lets the list be corrected from any location, though a compromised admin or owner session could also be used to edit it remotely. The Compliance API's Activity Feed, if your organization has set up that API, records such changes for auditing. The setting is **Allow owners to access this settings page from any IP address** in claude.ai and **Allow admins to access this settings page from any IP address** in the Claude Console.